**Why does Claude Code's `/code-review ultra` stop with "Could not find merge-base with main"?**

In Claude Code, both `/code-review ultra` and the `claude ultrareview` subcommand review a diff between your branch and a base branch. Building that diff requires a merge-base, meaning a commit that the two branches have in common. Claude Code looks for one with `git merge-base`, and when the lookup finds nothing, it refuses the review before the cloud session starts:

```text
Could not find merge-base with main.
```

A hint follows that first sentence and depends on whether you passed a base branch. One exception applies: on a clone that Claude Code can verify is complete, with at least one branch, it reviews every tracked file instead of refusing.